The SumUp plugin for Claude documents SumUp's online payment options as part of its bundled reference material. The options named in its marketplace listing are the Checkout Widget, the Checkouts API, the React Native SDK, the Swift Checkout SDK, webhooks and alternative payment methods. This online group sits beside server SDKs and terminal solutions among the plugin's 18 documented integration types.